**Do I need a dedicated framework to evaluate a Claude app?**

*A colleague says serious evals require adopting a proper eval framework and restructuring our repo around it. True?*

No. The runner for a Claude app eval should be simple and should look like the code you already have. Check how your repository does things, then follow it. A repo with a `scripts/` directory full of Click command-line tools gets one more Click CLI for the eval. A repo where everything runs under pytest gets a pytest test.

The runner still has to load inputs, run the app, grade outputs, write per-case results and print a summary, and either form can do all of that without a framework being imposed on the codebase.